**One tool list for everyone, or a different list per person**

An IT administrator at a publishing house deploys Claude for Word through an LLM gateway. All staff need the style-guide tool, but only editors should see the manuscript tracker. He is considering separate instructions for each team.

The Claude Office add-ins on third-party platforms read their connectors, which are remote MCP servers, from `mcp_servers`. The value is a JSON array holding one entry per server:

```json
[{ "url": "https://mcp.example.com/mcp", "label": "Research" }]
```

Where he supplies the array decides who sees what. Setting it in the add-in manifest gives everyone the same list; in the manifest URL, the JSON must be URL-encoded and placed after `#`. Returning it from a bootstrap endpoint, which supplies configuration to the add-in, lets the list vary by user. The editors-only tracker calls for the bootstrap endpoint.